**Q: We never finished setting up our plant profile. I figure the overnight pulse defaults to today's date in that case?**

It never picks today's date, because today has no data. The morning-plant-pulse skill in Claude for Manufacturing normally takes the production-day range from the `## Plant context` block and says which range it used, since nobody is there at 4am to be asked. With no Plant context at all, it uses the latest complete production day in the exports, says so in the freshness banner, and lists "no plant profile" among the gaps. It doesn't stop for the missing profile. The skill's reasoning is that a run blocked on a question produces nothing, which is worse than a partial report because the gap is only discovered at the meeting.